**Can a tool-calling agent on the Claude API keep requesting tools forever? My `while True` loop only breaks when the stop reason changes.**

A loop that exits only on `response.stop_reason != "tool_use"` has no upper bound of its own, so add one before production. Count the requests sent within a turn (one user question plus all its tool round trips) and stop at a limit you choose.

A second addition belongs next to it. The `stop_reason` field has values besides `tool_use`, such as `max_tokens`, and a basic loop treats them all as the end of the turn. Handle them explicitly.

If maintaining this cycle yourself holds no appeal, the tool runner is the ready-made alternative: it runs the same loop for you.